**Q: No payroll software connected here. Is the payroll-prep skill any use to me? And what if I connect Gusto and it blocks staging?**

It is useful in both cases. With neither Gusto nor QuickBooks Payroll connected, the payroll-prep skill in Anthropic's small-business plugin produces a validated run sheet, the checked person-by-person payroll, for manual entry. If Gusto is connected but its payroll blockers (conditions Gusto reports as standing in the way, such as paying by paper check) prevent staging through the connection, you receive the validated run sheet together with a plain-English list of those blockers. The skill tells Claude to say so without treating that result as a failure.